Hana, a data engineer at a logistics firm, tried asking Claude to describe each passage of an operations handbook before indexing it. She sent only the passage, so the request contained nothing about the chapter it belonged to or the procedures it referred to.

Contextual retrieval, as taught in Claude Academy's "Claude with Amazon Bedrock" course, changes what goes into the request. For each chunk (a piece of the split document), Hana sends two things to Claude together: the chunk and the original document it was cut from. Claude returns a short snippet of text that situates that chunk within the document, for the purpose of improving search retrieval. She repeats this for every chunk. If the handbook is too large for a single prompt, she can supply a reduced set of context, such as the opening chunks and those just before the target.